Anthropic's webinar "Building Products on Claude Opus 4.6 — A Customer Success Story with Shortcut and Hex" includes two live product demos. Shortcut gives one and Hex gives the other. In each, the company shows how it integrated Claude Opus 4.6 into its product, and Anthropic describes the demos as using real workflows and real results.